**Session Manager Script (Zoom Plugin, Video SDK Unity architecture)**

The Session Manager Script is the central component of the Unity architecture described by the Zoom Plugin, a partner-built Claude plugin in the anthropics/knowledge-work-plugins GitHub repository for planning, building and debugging Zoom integrations. In the plugin's Video SDK Unity reference, the Unity scene and its UI call into the Session Manager. The link runs both ways, because the Session Manager also updates the scene in return.